**I'm new to blockchain analytics. What would I actually type to Claude once the Allium connector is added?**

You would type ordinary requests in plain language. The Allium connector's listing in the Claude marketplace gives three examples:

- "Compare DEX volume across chains this month"
- "Show this wallet's holdings and P&L"
- "Chart ETH's price over the last 90 days"

The first compares volume on DEXes, meaning decentralized exchanges, across blockchains. The second looks at one wallet's holdings and its profit and loss. The third asks for a price chart over a set period. The listing says requests like these take you from question to analysis in one conversation.